Within Anthropic's finance plugin, the `audit-support` skill matches each account type with its key assertions for SOX 404 work, where scoping identifies significant accounts and relevant assertions. Inventory is matched with existence, valuation and completeness. Fixed assets are matched with those same three plus rights, giving existence, valuation, completeness and rights. Both rows belong to the skill's table of relevant assertions by account type.